**Q: A colleague told me the LSEG plugin's time series tool only does daily data. True?**

Your colleague has missed most of its range. The tool is `tscc_historical_pricing_summaries` on LSEG's LFA MCP Server, and it returns historical pricing summaries for any RIC. It supports two families of interval. Interday intervals are daily, weekly and monthly. Intraday intervals run from 1 minute to 1 hour. Within the LSEG Financial Analytics Plugin it is the sole tool in the Time Series category, which uses the placeholder `~~time-series`.